**Confused: one update left my Managed Agents agent's effort level alone, another reset it. Neither request mentioned effort. What's the difference?**

Look at whether the model `id` changed. When an update in Claude Managed Agents (beta) supplies `model`, the new object replaces the stored one and omitted fields are dropped. `effort` is the single exception, and it is conditional:

- If the `id` is the same as before, leaving out `effort` keeps the stored level.
- If the `id` is different, leaving out `effort` resets it to the new model's default.

So state the level explicitly whenever you switch models. In Python:

```python
updated_agent = client.beta.agents.update(
    agent.id,
    version=agent.version,
    model={"id": "claude-opus-5-6", "effort": "high"},
)
```

Other `model` fields, such as `inference_geo`, get no such treatment and aren't kept when omitted, even with an unchanged `id`.